An admin adds a plugin to a Slack channel, returns to an ongoing thread, and finds that Claude Tag isn't using it there. A removed plugin or skill likewise stays in effect in a thread that started with it. Each running thread holds on to its starting set, so the fix is to open a fresh thread. Adding or removing plugins and skills in Claude Tag reaches only threads that begin afterward.